**No asyncio rewrite needed**

Does a sheet-music service have to rewrite its Python backend with `async` functions so that Claude can keep talking while an orchestral score is engraved? It doesn't. Async tools on the Messages API are unrelated to `AsyncAnthropic`: the application answers the slow call with `"status": "running"` and sends the real result later. Anthropic's Python example uses the synchronous client and a thread pool for the slow work:

```python
from concurrent import futures
import anthropic

client = anthropic.Anthropic(max_retries=10)
executor = futures.ThreadPoolExecutor()

response = client.messages.create(model="claude-opus-5-6", max_tokens=16000, tools=tools, messages=messages)
```

The SDK retries 2 times by default, and a short API overload could then end the loop in the middle of an engraving job, hence `max_retries=10`. Those 10 retries usually take under a minute, or longer if the API says how long to wait. The loop still ends if the last retry fails or the SDK doesn't retry that error.